vendor-ai-review is a skill in the ai-governance-legal plugin, which lives in Anthropic's GitHub repository anthropics/claude-for-legal. It takes a vendor's AI terms, whether they arrive as an agreement, an addendum or the AI provisions of terms of service, and reviews them against the governance positions that the legal team has set. The issues it flags include training on the team's data, liability, changes to the model, and consistency with the team's own AI policy.